Who controls the data is what separates two kinds of storage around an agent on Claude Managed Agents. Memory features are managed natively by the platform. Operational records, meaning the authoritative data that the agent retrieves from and writes to, can instead live in a database that the developer's application controls. In the Claude Cookbook's fraud-review recipe, that application-controlled system of record is MongoDB Atlas, and it complements the native Managed Agents memory features while remaining distinct from them.